An editor returned a magazine draft in Google Docs covered in margin notes and proposed wording changes. The freelance writer asks Claude to address all the feedback, but the notes are out of its reach.

In Google Docs, Claude for Google Workspace (the beta Claude sidebar) cannot read, reply to, or resolve comments. To have Claude act on one, the writer pastes the comment into the chat. Claude also cannot accept or reject existing suggestions, so she handles the editor's suggestions herself. Claude's own changes land as direct edits, not as suggestions. If she wants to review each change first, she sets the mode selector at the bottom of the sidebar to "Ask before edits", the default. In that mode Claude describes what it is about to do and waits for her to click "Allow."